Moving a Claude Haiku 4.5 or Claude Opus 4.5 agent from the Claude API to Amazon Bedrock or Google Cloud does not change what it takes to get reasoning between tool calls. On all supported platforms, these two models interleave only when the deprecated extended thinking is combined with the interleaved thinking beta, whose header is `interleaved-thinking-2025-05-14`.